Inner TLS is the TLS connection from Anthropic to the proxy in your MCP tunnel deployment, and Anthropic checks it against the CA certificates you have registered on that tunnel. At least one of them has to be active. Until you register one, the tunnel cannot accept connections, and the agent MCP server picker in the Claude Console leaves it out. MCP tunnels, which carry traffic to MCP servers in a private network, are a research preview feature of Claude Platform.